People with a background in a specific field but no technical training now have a way to contribute to the AI ecosystem, and Vercel's Andrew Qu credits agent skills with opening that door. His evidence comes from the registry he built on Anthropic's open Skills spec. Non-developers, he reports, wrote some of the most popular skills on skills.sh.